Wanting a chart of where plugins get used, a data analyst at a furniture retailer looks for a column that names the app behind each row and finds none. Her request to the Claude API's beta Get Plugin Usage endpoint simply didn't ask for that breakdown. The `product` field is present only when the request groups by `product`:

```bash
curl -g "https://api.anthropic.com/v1/organizations/analytics/plugins?group_by[]=product" \
    -H 'anthropic-version: 2026-10-21' \
    -H "Authorization: Bearer $ANTHROPIC_API_KEY"
```

The key needs the `read:analytics` scope. Her chart should plan for at most three categories. On `/plugins`, `product` is only ever `cowork`, `claude_code` or `chat_cowork_unified` (Chat and Cowork unified, meaning Cowork's features inside claude.ai chat), because these are the only surfaces with plugin attribution. No `chat` or `office_agent` rows occur on this endpoint.